Olu copies a snippet from a sister team's repository into his own TypeScript service, and the import fails: his installed package has no client by that name. Both teams use Claude on Amazon Bedrock, but his project has sat on version 0.27.0 of the SDK since spring.

The snippet uses the Bedrock Mantle client, which appears in code as `AnthropicBedrockMantle`. Anthropic's TypeScript Bedrock SDK, `@anthropic-ai/bedrock-sdk`, introduced the Bedrock Mantle client in version 0.28.0, released on 2026-04-07. About two weeks later, version 0.29.0 (2026-04-23) made the Mantle client use the auth header.

Upgrading to 0.28.0 gives Olu the client. If the sister team runs 0.29.0 or later, he should go at least that far too, so that his Mantle client uses the auth header as theirs does.